**We're migrating from Amazon Bedrock (bedrock-runtime) to Amazon Bedrock. Our jobs run Claude Opus 4.6 and Claude Opus 4.8 without thinking. Do both carry over?**

Only Claude Opus 4.8 is listed on both. For turning off thinking through the Messages API, Amazon Bedrock names seven models against the ten on Amazon Bedrock (bedrock-runtime), and the three missing are Claude Opus 4.6, Claude Opus 4.5 and Claude Sonnet 4.6. Your Opus 4.6 job needs another model from the Amazon Bedrock list: Claude Opus 4.8, Opus 4.7, Sonnet 5 or Haiku 4.5, or else Opus 5, Haiku 5.5 or Sonnet 5.5, which allow thinking off at `high` effort or lower only. Sonnet 5.5 takes `between_tools`, while Opus 5 and Haiku 5.5 take `disabled`.